`tres-settings-management` is a skill in the TRES Finance plugin for Claude Code for viewing and modifying Organization Settings and Platform Settings. It works through the TRES MCP GraphQL API. The configuration it reaches includes feature flags, balance diff, commit strategy, cost basis strategy, ERP, pricing, sync boundaries, and enabling or disabling platforms, among other config.